For a town council's public session held as a Zoom webinar, residents need a button to signal that they want to speak, and the clerk wants to see those signals change live. The council's contractor is building both a web page and an iPhone app.

The Zoom plugin's Meeting SDK webinars reference, from Anthropic's knowledge-work-plugins repository, shows raise-hand calls for each. On the web, the client raises and lowers the hand, `bRaiseHand` on the current user holds the state, and `user-updated` payloads report changes. On iOS, the calls go through the webinar controller.

```javascript
client.raiseHand();
client.lowerHand();

const myself = client.getCurrentUser();
console.log('Hand raised:', myself.bRaiseHand);

client.on('user-updated', (payload) => {
  if (payload.bRaiseHand !== undefined) {
    console.log(`${payload.userId} ${payload.bRaiseHand ? 'raised' : 'lowered'} hand`);
  }
});
```

```swift
let webinarController = meetingService.getWebinarController()
webinarController?.raiseHand()
webinarController?.lowerHand()
```